A developer who recently joined a team runs the tests for Anthropic's computer use demo on her laptop. Nothing fails, yet none of the asynchronous tests seem to have executed.

The `verify` skill in the `computer-use-demo` directory of the claude-quickstarts repository warns about this. If `PYTEST_DISABLE_PLUGIN_AUTOLOAD` is set in the shell, `pytest` silently skips every async test. Because the skip is silent, the run can look healthy.

There are two fixes. She can unset `PYTEST_DISABLE_PLUGIN_AUTOLOAD`, or she can load the plugin explicitly:

```sh
pytest -p pytest_asyncio
```

Even a complete passing run does not count as verification under that skill. It treats `pytest`, `ruff` and `pyright` as CI's job, and it checks a change by building the Docker image, running it and driving the Streamlit UI with Playwright.